**Can one Claude message mix a hosted image with a local one (C#)?**

*So I've got one chart on a website and another that I've already base64-encoded into `imageData`. Do I need two messages, or can I ask about both at once? And how do I pass the link?*

A single user message handles both. In the Anthropic C# SDK, an image given by URL is an `ImageBlockParam` with a `UrlImageSource`. It can sit in the same `List<ContentBlockParam>` as a base64 image and the `TextBlockParam` that holds your question:

```csharp
new UserMessageParam
{
    Content = new List<ContentBlockParam>
    {
        new ImageBlockParam { Source = new Base64ImageSource { Data = imageData, MediaType = MediaType.ImagePng } },
        new ImageBlockParam { Source = new UrlImageSource { Url = "https://example.com/chart.jpg" } },
        new TextBlockParam { Text = "What is in these images?" },
    },
},
```

The link goes in the `Url` property of `UrlImageSource`.